**Create Session and Send Events in sessions without S3**

Create Session and Send Events, two endpoints of Anthropic's beta API, can block on the sandbox in some sessions. In a session with no S3 resource and no S3 skills folder, a Create Session request with `initial_events` can wait for the sandbox and fail if it does not start. A Send Events request in such a session can wait and fail in the same way.

```
POST /anthropic/v1/sessions
POST /anthropic/v1/sessions/{session_id}/events
```